# How to log in to Claude Code through the browser, and how to start over

These steps take a newly installed copy of Claude Code through its first browser login.

**1. Start Claude Code.** Run `claude` in your terminal. On first launch it opens a browser window for login, unless it can skip the prompt because of an approved API key or an earlier sign-in.

**2. Open the login page by hand if nothing appears.** When no browser opens automatically, press `c`. That key puts the login URL on your clipboard, and you paste it into a browser yourself.

**3. Sign in.** Use the account that you have. If your access comes from the Claude Console, enter your Console credentials. Creating an API key is optional for a Console login: you can sign in with one or without one.

**4. Bring the code back if the browser shows one.** The browser may display a login code after sign-in instead of redirecting back. Copy that code and paste it into the terminal at this prompt:

```text
Paste code here if prompted
```

**5. Confirm and continue.** The terminal reports `Login successful` when the login is complete. Press `Enter` to move on.

## Logging out to re-authenticate

To sign out and authenticate again, type this at the Claude Code prompt:

```text
/logout
```

Expect more than a new login screen afterward. The command also resets the first-launch setup state, so your next `claude` run takes you through both login and setup again.